Building a Mercado Pago integration in Claude Code, receiving its webhooks, preparing test data and reviewing the result are four separate jobs, and one marketplace plugin assigns a skill to each. In that order, the skills are named `mp-integrate`, `mp-webhooks`, `mp-test-setup` and `mp-review`. According to the Claude marketplace listing, one agent sits in front of these four skills and does the routing. The toolkit is listed under the name Mercado Pago.